**Q: Can I count on `installPath` to tell me where Claude Code really loads a plugin from?**

Usually, with two exceptions. In `claude plugin list --json`, `installPath` is the directory the plugin loads from. Built-in plugins don't have the field at all, and it isn't the load directory for a plugin that sessions load in place from its marketplace's folder.

For a plugin loaded in place, read two other fields, both of which need Claude Code v2.1.289 or later:

* `readFromFolder` is the plugin's source directory inside the marketplace's folder.
* `folderVersion` is the plugin's `version` as Claude Code loaded it from that folder. It can differ from the object's `version` field, and it is absent when the plugin didn't load or declares no version.